An internal wiki served over MCP might expose a page-fetching tool under a one-word name that looks harmless. Wrapping that server as custom tools for Claude Managed Agents (beta), where a self-hosted sandbox worker acts as the MCP client, runs into trouble if the word is already taken by a built-in agent tool. `read` is such a word, and so is `bash`. Pick another `name` before declaring the tool on the agent, as in this declaration:

```json
{
  "type": "custom",
  "name": "wiki_read",
  "description": "Fetch a page from the internal wiki by page ID.",
  "input_schema": {
    "type": "object",
    "properties": {
      "page_id": { "type": "string", "description": "The page ID" }
    },
    "required": ["page_id"]
  }
}
```